Getting from an existing .NET project to a working Claude API client involves one terminal command and two lines of C#. In the project directory, run `dotnet add package Anthropic` to add Anthropic's official C# SDK. Next, import the namespace at the top of `Program.cs` and construct the client:

```csharp
using Anthropic;

AnthropicClient client = new();
```

The variable `client` is now an `AnthropicClient`, the object through which requests such as `client.Messages.Create` are sent.